**Getting into the meeting: connection and callback faults in the Zoom Meeting SDK on iOS**

The Zoom plugin is a Claude plugin for planning, building and debugging Zoom integrations. It sits in the `partner-built` folder of Anthropic's `knowledge-work-plugins` repository on GitHub. One of its files is a troubleshooting guide for the Meeting SDK on iOS, titled "iOS Common Issues". The guide sorts problems into four areas: a join or start that fails with a generic error, delegate callbacks that are missing or late, audio route or interruption issues, and upgrade regressions. The first two areas both involve the join/start call, meaning the call that joins or starts a meeting.

A generic error on join or start does not name its cause, and the guide answers it with three checks. The developer validates the signature, looking at both its expiry and its role. The developer also confirms the mapping between meeting number and passcode. The remaining check is specific to the host flow, which must have a valid `ZAK`.

Callback faults show up differently. A delegate is the object an app registers to receive callbacks, and the symptom here is that those callbacks never arrive or arrive late. The guide gives two instructions. The first is about order: delegates should be registered before join/start is invoked. The second is about object lifetime: the developer should verify that lifecycle transitions do not deallocate coordinator or service objects.

The checks for a generic error concern the values the call depends on, while the checks for callbacks concern sequencing and which objects are still alive.